The ticketing API at Farah's manufacturing firm has no public address; it answers only inside the company network. As the cloud architect, she proposes linking the firm's network privately to Anthropic's so that Claude can look up tickets from Slack.

That design won't work with Claude Tag in an Anthropic-hosted environment. Private networking such as PrivateLink or VPC peering is not supported, and a service reachable only inside a private network can't be connected from that environment. A connected service must accept traffic from the internet.

Accepting internet traffic doesn't have to mean accepting everyone. Farah can make the API reachable from the internet over HTTP or HTTPS and restrict it with an IP allowlist containing Anthropic's published outbound IP addresses. Those addresses are shared across Anthropic services, so the entries admit Anthropic's infrastructure as a whole.